**Questions and answers: debugging and lookup with the Neon connector for Claude**

*What is the Neon connector?*
It is an entry in the Claude marketplace on claude.com that lets people manage their Neon projects directly through Claude. Requests are made as natural language commands, and the listing carries the tagline "Postgres, Object Storage, Managed Better Auth, and more".

*Which logs can it reach?*
For debugging, the connector queries logs from Serverless Functions and from Object Storage. Two of its tools have logs in their names: `list_log_fields` and `list_log_field_values`.

*Can it help when a query is slow?*
Yes. Tuning slow queries is one of the capabilities that the listing states, and a user asks for it in plain words like any other task.

*Does it cover Neon's documentation?*
Searching the Neon docs is supported. The documentation tools include `list_docs_resources` and `get_doc_resource`, and the tool list also contains an entry called `fetch`.

*What is there for Auth?*
The connector has a pair of tools named for it, `configure_neon_auth` and `get_neon_auth_config`.

*How might these fit together in one session?*
A developer tracking down a problem could ask Claude to query the Serverless Functions logs, then to search the Neon docs for the feature involved, and then to tune a query that has been running slowly. The listing's advice holds throughout such a session: every action should be reviewed and authorized before execution.